**Settling an argument with a chart**

Forty messages into a Slack thread, the growth team at a language-learning app still disagrees. Two people think signups fell twice last quarter because of a pricing test, and a third thinks the drops were seasonal. Lucía, the product manager, notices that nobody has posted an actual number.

This is a case for charting a metric on demand with Claude Tag. Lucía asks in the channel where the metrics get discussed:

```text
@Claude show signup growth by week for the last quarter, and explain the two dips people were debating above.
```

Claude queries the data warehouse, the database where the analytics tables live, and posts a chart with a short answer in the thread. The channel needs a warehouse connection, such as BigQuery or Snowflake, to run that query.